Versions of Claude Desktop older than 19.9903.0 disable all built-in tools when each entry in `disabledBuiltinTools` is an object. Administrators of Claude Desktop on third-party (3P) who use objects with `surfaces` avoid this by leaving at least one plain name in the list. When no tool should be removed everywhere, the name to use is `mcp__none__none`, which corresponds to no tool and has no other effect:

```json
[{ "tool": "WebSearch", "surfaces": ["claude"] }, "mcp__none__none"]
```